Halfway through writing her own instructions on how an agent should handle PDFs and spreadsheets, a developer at a catering company wonders whether someone has already done this work. Her agent reads supplier PDFs and prepares order workbooks.

Claude Managed Agents (beta, header `managed-agents-2026-04-01`) offers pre-built Anthropic skills, which are ready-made packages of expertise for common document tasks. They are `pptx` for PowerPoint, `xlsx` for Excel, `docx` for Word and `pdf` for PDF. Every workspace already has them, so nothing has to be created or uploaded. She names the two she needs in Python:

```python
agent = client.beta.agents.create(
    name="Order Planner",
    model="claude-opus-5-6",
    system="You prepare catering orders.",
    skills=[
        {"type": "anthropic", "skill_id": "pdf"},
        {"type": "anthropic", "skill_id": "xlsx"},
    ],
)
```

The agent uses each attached skill automatically when the task calls for it.